Granting someone an IAM role for Claude Models on Google Cloud (Anthropic managed) gives them that role in all workspaces of the project at once. The reason is that these identity and access management roles attach to the Google Cloud project. To choose which of those workspaces a given API call runs in, the application names it in the request's base URL.